`./workshop breakout chief-of-staff` is the command that launches the Chief of Staff breakout of Anthropic's agent-sdk-workshop, an exercise in building an agent that supports a startup CEO. Run it from the root of the repository:

```bash
./workshop breakout chief-of-staff
```

Once it starts, pressing Enter runs the default task, which is board meeting prep. Typing a task of your own runs that task instead.